**Q: Total beginner question: I'm calling Claude from Swift with `LanguageModelSession`. Which reference do I open for that class, and which for the API behind it?**

Two references cover different layers. `LanguageModelSession`, along with `@Generable`, `Transcript` and `Tool`, belongs to Apple's Foundation Models framework, so look those up at https://developer.apple.com/documentation/foundationmodels. Beneath the Claude for Foundation Models Swift package (beta) sits the Messages API, which the Claude API reference describes. One line of code can mix Apple's types with the package's:

```swift
let session = LanguageModelSession(model: model, tools: [FindRestaurantsTool()])
```

Here the session is Apple's type, `FindRestaurantsTool` is your own type conforming to Apple's `Tool`, and `model` can be a `ClaudeLanguageModel`, which the package defines. The package's source is on GitHub at https://github.com/anthropics/ClaudeForFoundationModels.